**Do I have to dig the token out of `stop_details` and attach it by hand when I'm working through the SDK's thread helper?**

You don't. When a request enables Resumable Messages (beta), the Claude SDK's thread helper sends the resumption token for you. Your part is to trigger the resume, in one of two ways:

- create a new tool runner on the thread, or
- send a request with no messages.

Either one continues the paused turn. If the SDK's automatic resuming is in use, the thread helper resumes the turn without that step. Automatic resuming doesn't apply if you bypass the helper and set `thread` (`Thread` in C# and Go) on the request yourself.